The Task 5 (Report Assembly) workflow is the last step of the initiating-coverage skill, part of the equity-research plugin in Anthropic's financial-services GitHub repository. Its closing reminder defines what Claude is expected to hand over: the final, publication-ready equity research report. The wording rules out three lesser forms one by one: "This is not a draft. This is not a summary. This is not an outline." It then names the deliverable in capitals as the "FINAL PUBLICATION-READY REPORT." Task 5 builds this document from the company research, financial model, valuation and charts produced in Tasks 1-4.